# How to carry an agent's notes into a later session with the memory tool (Claude API, Python)

The memory tool, `memory_20250818`, lets Claude write files under `/memories` and read them back later. It runs client-side: Claude issues the tool calls, and your application executes them against storage that you implement. These steps follow the Python memory demo in the Claude Cookbook's context engineering notebook (published March 20, 2026). `MemoryToolHandler` and `run_research_session` are that notebook's own class and helper. The first is the file backend, and the second runs the agent loop.

**1. Create one backend and hand it to the first session.**

```python
memory = MemoryToolHandler()
memory_s1 = run_research_session(
    S1_TASK,
    memory_handler=memory,
    max_turns=15,
    label="memory/s1",
)
```

**2. Say where the notes go and who will use them.** The prompt in `S1_TASK` ends by telling the agent to "save your comparative findings to /memories so a follow-up session can build on them." One clause names the location and announces a later reader.

**3. Give the follow-up session the same backend.**

```python
memory_s2 = run_research_session(
    S2_TASK,
    memory_handler=memory,  # SAME handler as Session 1
    max_turns=12,
    label="memory/s2-with",
)
```

Calling `MemoryToolHandler()` again here would produce a fresh, empty `/memories` directory, and the earlier notes would be out of reach.

**4. Tell the follow-up how to split its effort.** `S2_TASK` includes this instruction: "Use information from /memories for organisms already covered there; read source documents for any organism not yet captured." Saved notes cover the finished work, and document reads are reserved for the gaps.

The demo handler guards against path traversal such as `../../etc/passwd`. A production backend should also cap file sizes and total directory size.